The developer of a recipe assistant already stores every recipe as an array of steps. She wants Claude's answers to point back to those steps, and she is unsure how to send an array where she used to send one string.

The Claude Messages API has a shape for this: the custom content document, one of the document types that works with citations (references from an answer to supporting passages). Inside the `document` block, `source` takes `"type": "content"` and a field named `content` that holds a list of content blocks. Each step becomes one text block:

```json
{
  "type": "document",
  "source": {
    "type": "content",
    "content": [
      {"type": "text", "text": "Preheat the oven."},
      {"type": "text", "text": "Whisk the eggs."}
    ]
  },
  "citations": {"enabled": true}
}
```

The word appears twice with separate roles: `content` is the value of the source's `type`, and it is also the name of the list.